**Our Claude Platform on AWS org has three workspaces: Default, "staging" (already has a key), and "prod" (no key, lots of data). Which can take a new KMS key?**

Only "prod" qualifies. Setting up a customer-managed encryption key (CMEK) on Claude Platform on AWS calls for a workspace with no key attached, which rules out "staging", and the Default Workspace is excluded outright.

Even so, "prod" isn't the ideal candidate. Data that already exists in a workspace stays under Anthropic's key, so attaching your AWS KMS key doesn't bring the accumulated data under it. Creating a fourth, brand-new workspace and attaching the key there is the better route.